An HR business partner at a logistics company learns on Monday morning that a warehouse supervisor has gone out on leave. She knows several dates now matter, and she wants something watching them from the start without first assembling a full file on the case.

The log-leave skill handles this moment. It belongs to the employment-legal plugin, also called the Employment Counsel plugin, in Anthropic's claude-for-legal repository on GitHub. The skill adds a new leave to the leave register, the file of leave entries, using the minimum information needed to start tracking deadlines. It is meant for use when an employee goes on leave and the user wants the leave tracker to watch three clocks from day one: designation, certification and exhaustion. She runs `/employment-legal:log-leave`, supplies the basic details, and the supervisor's leave is entered in the register.